To be sure that an answer written to the bucket reached Anthropic, look for two values together: `closed` in `status.type` and `responded` in `status.reason.type`. In Enterprise Frontier Safeguards (beta), they matter when your team replies to a Safety Case, an investigation request, with a response file instead of the Safety Cases API. Write the file first, then let a day pass for Anthropic's scheduled check. A `null` `status.reason` is possible even after receipt. Both fields are in the Safety Case file under the `review-cases/` prefix of your Case bucket.